**`conflicting_memory_id`**

`conflicting_memory_id` is an optional string field of the `memory_path_conflict_error`, the HTTP 409 error that the beta Memories API for Claude Managed Agents memory stores returns for a taken or overlapping path. It holds the ID of the memory that blocked the write, in the form `mem_...`. If that memory can't be identified, the value is an empty string, and the request should be retried.